The on-call phone at a telecom reseller rings whenever the transcript importer logs any error. The developer wants it to wait quietly through brief outages and alert a human only when waiting will not help.

The Compliance API's three local session endpoints (list, retrieve and messages, under `/v1/compliance/apps/sessions/local`) separate these cases for Claude Enterprise organizations. A 503 comes back while session listings or captured content are temporarily unavailable, so trying again later is reasonable. A 404 with the message `Local sessions are not available.` means the parent organization does not have local sessions, and all three endpoints answer that way.

The importer should check the message text as well as the status code, because 404 has another cause: the retrieve and messages endpoints also return it for a session under zero data retention.